# Does a stored Claude Tag credential ID survive a new secret?

Automation that saves the `id` of a Claude Tag Bundle credential has to know when that value goes stale. The answer depends on how the secret was replaced, and the Activity Feed reports each route differently. The feed records changes while the Compliance API is on. The Claude Tag API is in beta, for Claude Enterprise organizations only.

**The ID survives in two cases.**

* Your code sends the new secret to the Claude Tag API. The event is `ccr_agent_proxy_credential_updated`, so a filter that watches only for rotations misses it.
* A sign-in or an automatic renewal replaces the secret of an `oauth2_authorization_code` credential. The event is `ccr_agent_proxy_credential_rotated`, and it carries no Bundle ID, so grouping by Bundle drops it.

**The ID needs attention in two cases.**

* A person enters the secret in claude.ai. The event is again `ccr_agent_proxy_credential_rotated`, but here the credential gets a new `id`.
* Someone signs in for an `mcp_oauth` credential. The feed shows one credential created and another deleted.

A rotation event therefore doesn't prove that the ID changed. This Python helper compares the IDs from before and after:

```python
def new_id_after_rotation(event):
    if event["credential_id"] != event["previous_credential_id"]:
        return event["credential_id"]
    return None
```

IDs are a dependable basis for this logic even where details are missing. If the organization uses a customer-managed encryption key or couldn't be checked for one, credential and rule events keep their IDs while fields such as `updated_fields`, `hosts` and `methods` are empty, whatever changed. In every organization, these events exclude the secret itself and the text of path prefixes and path patterns.